# Questions and answers: keys and headers for Claude Platform admin scripts

**What are personal keys and service account keys?**
They are API keys created in the Claude Console, available since August 27, 2026. A personal key acts as the person who holds it, and a service account key acts as a service account. Each carries the permissions of its account.

**When do they stop working?**
A personal key ends when you leave the organization. A service account key ends when the service account is archived.

**Why would an organization prefer them to workspace API keys?**
Because each key is tied to an account, organization admins can more easily track usage per account and ensure that key usage is legitimate. Workspace API keys have not been removed; they remain supported as a legacy option.

**Which scope does a script need to call admin endpoints?**
These keys are scoped either to one workspace or to the whole organization. The organization scope works on admin endpoints. It also works in any workspace where the key's account is a member and can use the API.

**Does an API key cover every administrative action?**
Not by default. Since January 7, 2027, API keys can't perform sensitive actions, such as inviting members, in a Claude Console organization unless a setting that allows it is on. An access token is used for those actions instead.

**Do enterprise administration requests need a version header?**
Yes. The `anthropic-version` header belongs on every request to the Compliance API, the Claude Enterprise Analytics API, and the Claude Enterprise endpoints of the Admin API, which cover user management and spend limits. This matches the practice in the rest of the Claude API.